**curl to `/v1/organizations/webhooks` returns 404. I triple-checked the path. What else causes this?**

A correct path can still produce a `404` with the Claude API's organization webhooks beta. There are five causes:

1. The request lacks the `anthropic-beta: webhooks-2026-10-07` header. Check this first with curl, since you must add it yourself, whereas the SDK and CLI send it for you.
2. Anthropic hasn't turned on organization webhooks for your organization.
3. Your organization has HIPAA readiness enabled, which rules out organization webhooks.
4. The credential is of a kind these requests don't accept. Accepted kinds are an Admin API key, an `org:admin` access token, and a personal or service account key scoped to the organization.
5. On requests for one endpoint, the `webhook_endpoint_id` matches no endpoint in your organization.